**Q: One of our suppliers rolled the tooling cost into the per-piece price. What happens to that bid when the claude-for-manufacturing plugin lines it up against the others?**

The bid stays in the comparison and gets a flag. In the plugin's supplier-bid contract, the field `tooling_in_unit_price` records whether tooling is included in the piece price. When it is true, the `supplier-quote-request` skill shows the bid at its comparison step (step 12) and flags it, because a piece price with tooling folded in is not comparable to a bid that quotes tooling separately. A bid with tooling kept apart looks like Example Finishing's in the contract's worked example:

```yaml
tooling_price: 0
tooling_in_unit_price: false
```